**Worked example: a payment reminder action in the Email Agent Demo**

Suppose a user of Anthropic's Email Agent Demo says, "I often need to send payment reminders to ACME Corp". The demo's action-creator skill turns such a request into an action template, a TypeScript file for a one-click email operation.

The skill wants templates tied to the user's real workflows, vendors, teams and processes, so the file takes the kebab-case name `send-payment-reminder-to-acme.ts`, not the generic `send-email.ts`. An illustrative `config` makes the invoice number the one required parameter:

```typescript
import type { ActionTemplate, ActionContext, ActionResult } from "../types";

export const config: ActionTemplate = {
  id: "send-payment-reminder-to-acme",
  name: "Send Payment Reminder to ACME",
  description: "Emails ACME Corp about an invoice",
  icon: "📨",
  parameterSchema: {
    type: "object",
    properties: {
      invoiceNumber: { type: "string", description: "Invoice to mention" }
    },
    required: ["invoiceNumber"]
  }
};
```

Here `name` is the UI label and `icon` is optional. A property may instead be a number or boolean, and may carry `enum` or `default`.

Inside the handler, the `ActionContext` object sends the message. `context.sendEmail` takes `to`, `subject` and `body`, while `cc`, `bcc` and `replyTo` are optional.

```typescript
const result = await context.sendEmail({
  to: "recipient@example.com",
  subject: "Payment reminder",
  body: `Reminder about invoice ${params.invoiceNumber}`
});
context.notify("Reminder sent", { priority: "normal", type: "success" });
```

The notification's `priority` may be high, normal or low, and its `type` may be info, success, warning or error. The handler could also write into the chat with `addUserMessage`, `addAssistantMessage` or `addSystemMessage`, or tidy the mailbox with `archiveEmail`, `starEmail`, `unstarEmail`, `markAsRead`, `markAsUnread`, `addLabel` or `removeLabel`.

Later in a conversation, the agent supplies a specific invoice number, which creates an action instance that appears as a clickable button in the chat.